A project manager at a dental group has to schedule the work of linking Zoom Phone to the group's booking tool, and he needs the tasks in order.

The `build-zoom-phone-integration` skill in the partner-built Zoom plugin (Anthropic's knowledge-work-plugins repository) gives a common lifecycle pattern of seven steps:

1. Provision account prerequisites: Zoom Phone license, admin setup and SMS readiness.
2. Create an OAuth app and scopes in Marketplace.
3. Choose the integration surface: Smart Embed, REST plus webhooks, or URI launch.
4. Capture real-time events through Smart Embed events and/or webhooks.
5. Persist call identifiers and correlate records.
6. Apply migration-safe data mapping (v1 -> v2 -> v3) and handle renamed fields.
7. Harden security with origin validation, webhook signature validation and least-privilege scopes.

His schedule therefore opens with licensing and admin setup, followed by the OAuth app.